Kwame builds web front ends and installs most of his command-line tools as global JavaScript packages. His team's onboarding notes tell newcomers to get Anthropic's terminal coding assistant the same way, and he wonders whether those notes are still right.

They need updating. Claude Code does have an npm package, `@anthropic-ai/claude-code`, and the command for it is still listed:

```bash
npm install -g @anthropic-ai/claude-code
```

However, the README of anthropics/claude-code marks this method as deprecated and says: "Installation via npm is deprecated. Use one of the recommended methods below." A badge at the top of that README lists Node.js 18+.

The recommended replacements are `curl -fsSL https://claude.ai/install.sh | bash` for macOS and Linux, and the PowerShell command `irm https://claude.ai/install.ps1 | iex` for Windows. Kwame swaps the npm line in the onboarding notes for these two.